A Claude Agent SDK session's working directory holds two kinds of state: the working-directory artifacts and the project-tier `CLAUDE.md` memory file. The user tier of memory is stored elsewhere. With `CLAUDE_CONFIG_DIR` set, it is the `CLAUDE.md` file under that directory, and without the variable its path is `~/.claude/CLAUDE.md`.